**Q: When do the MCP servers in a Claude Code subagent's `mcpServers` actually connect and disconnect? I assumed each entry gets its own fresh connection.**

That depends on the kind of entry. An inline server, one whose configuration is written out in the agent file, is connected when the subagent starts, provided the trust rule for the agent file's folder allows it. It is disconnected once the last agent using it finishes, so if several agents are using the server, it stays connected until all of them are done. A string reference such as `github`, which names a server already configured in your session, doesn't get a new connection at all. It shares the connection the parent session already has.